**I'm estimating the work to take a Claude Compliance API prototype to production. Which architecture choices belong on the list?**

Three, and they are independent of the endpoints themselves.

1. **Feed consumption.** Decide how you read the Activity Feed: periodic window polling bounded by `created_at.gte` and `created_at.lt`, or cursor-driven incremental reads that carry a cursor from one response to the next request.
2. **SIEM correlation.** Decide how the integration's output is correlated with your security information and event management (SIEM) system. Each `Activity` carries fields, such as `actor.user_id`, that can be joined against events already there.
3. **Long-term storage.** Decide where long-term copies of activity and content live.